Priya runs a small design studio whose staff use Claude on a Team plan. A colleague mentions that a project tool they like has an option to log in with an existing Claude account, and Priya wants to know whether that is a real, supported route before anyone clicks it.

It is. Signing in to other apps with Claude is a feature that lets a user sign in to another app using their Claude account. It works on Team and Enterprise plans, and it is in beta. On a Team plan like Priya's, a user signs in on the app's own site. Enterprise plans carry a restriction: users there can't sign up for an app while they connect it to Claude.